"We go through Amazon Bedrock, so I assumed the hands-off way of running Claude Code wasn't for us," says a backend developer at a logistics company. He still approves each routine action by hand.

His provider doesn't rule it out. Auto mode, in which Claude Code skips routine permission prompts and a classifier blocks what it judges irreversible, destructive, or aimed outside the environment, is available to all users on every provider. That includes the Anthropic API, Claude Platform on AWS, Amazon Bedrock, Google Cloud's Agent Platform, Microsoft Foundry, and signed-in Claude apps gateway sessions.

If Claude Code reports auto mode as unavailable for his account, he should check auto mode's full requirements. They also cover which models are supported and the organization-level control that exists on Team and Enterprise plans.